The AWS account you select for Amazon Bedrock zero data retention (ZDR) should end up serving eligible end customers and no one else. After opt-in, ZDR covers all it sends to the models in AWS's program, a set that might not include every model your Anthropic terms cover. Put ineligible end customers and your company's own usage in a different account, and leave that one out of the opt-in. Exclude any account that already serves end customers with Enterprise Frontier Safeguards.